**Q: We run Keycloak, not Okta or Entra. Will Claude apps gateway even work with it?**

Yes. Any OpenID Connect (OIDC)-compliant identity provider works, including Okta, Microsoft Entra ID, Google Workspace, Keycloak, Dex, PingFederate and others. Check yours against three requirements:

1. It serves the discovery document at `/.well-known/openid-configuration`, over HTTPS in production.
2. It supports the authorization-code flow.
3. It returns `email`, and optionally `groups`, in the id_token, or serves those claims from its userinfo endpoint.

If the claims come from the userinfo endpoint, set `oidc.userinfo_fallback: true` in the gateway's `gateway.yaml`:

```yaml
oidc:
  userinfo_fallback: true
```

The `groups` claim is optional, while `email` has to be available from one of those two places.